Silence from his monitor reassured a developer at a commercial real estate brokerage. He had built a poller over his organization's event stream to flag vanished Claude conversations, and it had never fired for the recurring job that summarized lease listings. Then a broker mentioned removing that job weeks earlier.

The poller watched the Compliance API Activity Feed, which cannot serve as this alarm. When a user deletes a scheduled task, the sessions started by its runs are deleted with it. The Activity Feed records neither event: not the task's deletion, and not the deletion of those sessions. The remote session endpoints stop returning a deleted session, and its transcript is not recoverable through the Compliance API.

For a Claude Enterprise organization like his, the fix is to copy in advance. He pulls cloud runs of Cowork scheduled tasks from the remote session list on a regular schedule and saves the transcripts he needs.